Sofia's linter hunts for a configuration file on every run, checking several directories it has no access to. When Claude Code runs it in isolation, those checks produce reports about blocked paths. She expects them, and they bury the reports she does want to read.

Claude Code offers `sandbox.ignoreViolations` for this. The sandbox isolates Bash commands from the filesystem and network on macOS, Linux and WSL2. This setting silences violation reports for paths that a command is expected to probe, which describes the linter's search exactly. It concerns the reports. Controlling which paths sandboxed commands can read and write is the job of a different setting, `sandbox.filesystem`.

Sofia can add `sandbox.ignoreViolations` to any settings file: user (`~/.claude/settings.json`), project (`.claude/settings.json`), local (`.claude/settings.local.json`) or managed.